The Resend connector, an MCP server listed in the Claude marketplace, names its tools in lowercase with hyphens, starting with a verb and following it with the thing acted on. Its tools include:

```
add-contact-to-segment
cancel-email
compose-broadcast
compose-template
create-api-key
create-automation
create-broadcast
create-contact-import
create-domain-claim
create-webhook
duplicate-template
get-automation-runs
```

Each name combines an action, such as add, cancel, compose or get, with a Resend object such as an email, template or webhook.